While reviewing a teammate's pull request, Darnell notices that the window, the interface manager and every video tile get built in one place. He wants to check when each piece is supposed to be created as a meeting starts up.

For a Custom UI app on the Zoom Meeting SDK for Windows, the Zoom plugin's Custom UI Video Rendering example, in Anthropic's knowledge-work-plugins repository, splits the work across two meeting statuses. Both arrive through the `onMeetingStatusChanged` callback.

When the callback fires with `MEETING_STATUS_CONNECTING`, the app creates its window and the Custom UI manager, and the example sets up the video container at this stage too. When it fires with `MEETING_STATUS_INMEETING`, the app creates the video elements, meaning the active speaker element and the elements for specific participants.

Darnell can ask his teammate to keep window and manager creation under the connecting status and move element creation to the in-meeting status.